# Timeline: A Stranger's First DM to a Claude Code Discord Bot

This sequence follows a new user contacting a bot run by the Discord plugin for Claude Code (claude-plugins-official, `external_plugins/discord`) under its default DM policy, `pairing`.

**The message arrives.** The plugin's MCP server re-reads `~/.claude/channels/discord/access.json`, as it does on every inbound message. All access state lives in that file.

**A code goes back.** The sender is unknown, so the message is dropped and the bot replies with a 6-character pairing code, such as `a4f91c`.

**The owner decides.** From the assistant session, one command approves and another refuses:

```
/discord:access pair a4f91c
/discord:access deny a4f91c
```

Approval adds the person to `allowFrom`, the allowlist, and sends a confirmation on Discord. Denial throws away the pending code, and the sender hears nothing about it.

**An ID is recorded.** Pairing captures the user's snowflake automatically. A snowflake is a permanent numeric ID like `184695080709324800`, and the allowlist stores it because usernames can change and snowflakes cannot. The same list can be edited by hand with `/discord:access allow <id>`.

**The next message passes.** No restart is needed, since the `/discord:access` skill commands edit the file that the server keeps re-reading. If `ackReaction` is set, the bot reacts on receipt to show the message was seen. That setting takes a Unicode emoji directly, or a custom server emoji written in full as `<:name:id>`, with the ID taken from the end of the emoji's copied link. An empty string disables it.

**Access ends.** `/discord:access remove 184695080709324800` takes the user off the allowlist.